Spawning a subagent is the workaround for a prompt caching constraint on the Claude API: switching models mid-session invalidates the cache. The subagent takes the sub-task and runs it on the cheaper model, while the agent's main loop continues on the one model it has been using. On Managed Agents, the subagent is expressed as a `multiagent` roster entry.